**After turning on citations, my code that read only the first item of `content` prints half a sentence. What changed in the Claude response?**

With citations enabled, the Messages API returns the answer as several `text` blocks. A block stating a supported claim has a `citations` list attached, and linking words can arrive in blocks that lack the field altogether:

```json
{
  "content": [
    { "type": "text", "text": "According to the document, " },
    {
      "type": "text",
      "text": "the grass is green",
      "citations": [
        {
          "type": "char_location",
          "cited_text": "The grass is green. ",
          "document_index": 0,
          "document_title": "Example Document",
          "start_char_index": 0,
          "end_char_index": 20
        }
      ]
    }
  ]
}
```

Read all the text blocks in order to rebuild the full answer, and don't assume each one has citations.